`VideoCanvasManager.h` is the header that declares the `VideoCanvasManager` class in the Zoom plugin's Windows video-rendering example for the Zoom Video SDK, part of Anthropic's `knowledge-work-plugins` repository. It includes `windows.h` and `"zoom_video_sdk_interface.h"`, along with the standard `map` and `vector` headers. After the includes and before the class declaration, it uses the `USING_ZOOM_VIDEO_SDK_NAMESPACE` macro.

```cpp
#pragma once
#include <windows.h>
#include <map>
#include <vector>
#include "zoom_video_sdk_interface.h"

USING_ZOOM_VIDEO_SDK_NAMESPACE
```